So that users need not re-type what they have already written, Claude's default request during setup for anything more than a sentence is "Paste a link or a doc, or give me the short version." It applies to material like a handbook, matter portfolio, jurisdiction list, style guide, escalation matrix, playbook or company description, and comes before any request to recall it from memory. The rule belongs to the cold-start-interview skill of `legal-builder-hub` in anthropics/claude-for-legal.